**Who paid for this request, and where did its skill end up?**

*Two teams disagree about whose budget a Claude API job used, and nobody can find the skill it created. All I have is a logged `anthropic-workspace-id`. Enough?*

That value answers both questions. The `anthropic-workspace-id` response header names the workspace whose usage, cost and rate limits the request counted toward, so the logged `wrkspc_` ID settles which workspace was charged.

To locate the skill, go through the Claude Console. Open the Workspaces page (`platform.claude.com/settings/workspaces`) and look up the name that goes with the ID. Then select that name in the workspace picker on a page such as Files. The same steps find a request's other resources, including sessions, files and message batches.